A beekeeping-supply shop already has its hive-advice agent described in `hive-advisor.json`, and the developer has been retyping each field as a command-line option. The retyping is unnecessary. `ant`, Anthropic's CLI for the Claude API, can take a whole request body from stdin, in JSON or YAML:

```sh
ant beta:agents create < hive-advisor.json
```

Three forms of stdin are reliable: a `< file` redirect like this one, a heredoc written inline in the script, and a here-string (`<<<"$body"`), which bash and zsh provide. In each case the data is ready the moment `ant` starts. Output from a command that is still running (`cmd | ant ...`) lacks that guarantee and can be missed. Agents are a beta resource, and the `beta:` prefix makes `ant` send the right `anthropic-beta` header automatically.